# Claude's voice mode by platform: mobile compared with web and desktop

Voice mode, Claude's spoken-conversation feature, is in beta and open to Free, Pro, Max, Team, and Enterprise users. It works on three surfaces: Claude Mobile (iOS and Android), Claude Desktop, and the web. The phone is the device it is built to work best from. A sound wave symbol starts it everywhere, but the controls sit in different places.

| Task | Mobile (iOS and Android) | Web and Claude Desktop |
|---|---|---|
| First step | Open the Claude app | Log in and start a new chat |
| Location of the sound wave symbol | In the text input field, next to the microphone icon | Lower right corner of the chat window |
| Changing the voice later | Settings button, bottom left corner, during a voice chat | **Settings > General**, under **Voice settings** |

On a phone, the sequence after tapping the icon is to choose a voice and begin speaking. On the web and desktop, the spoken prompt appears in the chat input automatically, and Claude replies once the user has finished.

Claude presents several voices when a user first starts voice mode, and the choice is not permanent. The web and desktop settings play a preview of a voice when its option is clicked, and clicking the option again ends the preview. The mobile settings button lets the user tap both a preferred voice and a preferred pace while chatting in voice mode.